"Premium creator rooms" is the second use case on the iOS High-Level Scenarios page of the Zoom plugin's video-sdk skill, found in Anthropic's knowledge-work-plugins repository. According to the plugin, these rooms have host and moderator controls, rules for audience visibility, and a hand raise queue. The participant list is event-driven, and the room shows speaker highlights.